A marketing team with a product image or a URL and a need for video ads and social content can use either as the starting input in Higgsfield AI. The platform's Claude Marketplace listing, under "Create campaign content," also says that variations can be produced to suit different channels and different audiences.